**Q: Claude Code inspects `bash -c` scripts for dangerous deletes. Can I switch that off, and does it disable all the rm protection?**

You can switch it off on Claude Code v2.1.288 or later, and it doesn't disable everything. Setting `CLAUDE_CODE_DISABLE_INLINE_SHELL_RM_PROMPT` to `1` stops Claude Code from reading scripts passed to a shell with `-c`, such as `bash -c 'rm -rf ~'`, for critical-path removals. Claude Code still checks the shell variable and positional parameter targets in those scripts, and the other critical-path checks keep running.

Set the variable in the environment that launches Claude Code, because a copy delivered through a settings `env` block is ignored:

```bash
export CLAUDE_CODE_DISABLE_INLINE_SHELL_RM_PROMPT=1
claude
```